The finance lead at a catering company asks a developer two things before the kitchen-planning projects in claude.ai are upgraded: will the department labels survive, and where will existing conversations be counted?

Those labels are project tags (beta, header `ce-project-tags-2026-10-09`). An upgrade archives the classic project and creates an upgraded project in the new projects experience, which normally receives the classic project's tags. The exception is by date: a project upgraded on or before November 30, 2026, might need its tags added again, using the upgraded project's ID.

Existing conversations don't move. Usage from chats and sessions that started before the upgrade still counts under the classic project and its tags, so a report on one department should include both projects.